Lucía leads a mobile development team whose members run coding sessions in the cloud. After several of them report trouble, she wonders whether an administrator turned the feature off for the whole organization, but searching the settings history for "cloud" returns nothing.

The identifier uses "web" instead. In the Compliance API activity feed, a change to an organization's Claude Code cloud sessions setting is recorded with the update type `claude_code_web_enabled`. She requests settings activities:

```
GET /v1/compliance/activities?activity_types[]=claude_organization_settings_updated
```

and scans each activity's `updates` array for an entry such as:

```json
{"type": "claude_code_web_enabled", "previous_value": true, "current_value": false}
```

`current_value` is the state after the change and `previous_value` the state before it; each is a boolean or null. If the first page shows nothing, she continues paging until `has_more` is `false`.